Tomás, an embedded developer, flashes firmware to a board and waits ten minutes for tests between prompts. To avoid a slow reply afterwards, he has been sending Claude Code a throwaway "still here" message every few minutes.

He can drop the habit by choosing how long the prompt cache lasts. That duration is the time to live (TTL), the idle gap that cached context survives. For the main conversation, meaning interactive turns, `-p` runs, and Agent SDK turns, Claude Code offers two controls: the `promptCacheTtl` setting and the `CLAUDE_CODE_PROMPT_CACHE_TTL` environment variable.

```bash
export CLAUDE_CODE_PROMPT_CACHE_TTL=1h
```

Both accept exactly `5m` or `1h`. Claude Code ignores any other value, so `30m` or `60m` does nothing. Both also require Claude Code v2.1.242 or later. The one-hour TTL charges a higher rate for cache writes, which is the trade for surviving his test runs.